**Why a PowerShell change checked on a Mac is unverified**

A PowerShell file that looks perfectly fine on macOS can fail to parse outright on Windows, and macOS offers no PowerShell in which to find that out. Verification therefore needs a real Windows host with Windows PowerShell 5.1, where parsing is established first and behaviour is tested afterwards. Until such a run has happened, Claude is told not to state that the `.ps1` scripts work. The rule appears in the `verify` skill of Anthropic's claude-for-msft-365-install plugin.